Reasoning, agentic capabilities, tool use and overall answer quality are the four areas where You.com saw gains for many users after integrating Claude across its features. The quality in these areas "has increased so much," in the words of the executive who made the claim in Anthropic's customer story. That executive was You.com's CTO, Bryan McCann, who did not tie the remark to a particular Claude version.